**The Claude Science Windows app can't set up its window engine**

A first launch of the old Claude Science desktop app on Windows may end with a report that the app window engine couldn't be set up. That engine has to be downloaded before the window appears, so the usual cause is a download server the app couldn't reach. Confirm that the PC is online. On a corporate network, the request for IT is to allow the domain that hosts the engine: `downloads.claude.ai`.